**What does the Compliance API record about Claude artifact apps?**

*Can I use the Compliance API to see who installed an artifact as an app and who granted it full access?*

No, neither event is logged. For artifacts installed as apps (beta), the Compliance API records two things, opening an app and access checks, and both show up as artifact views.

Four kinds of activity leave no log entry: installs, the answers users give to permission requests, what an app does on the computer, and changes to the three organization settings. Those settings are Install as app, App permissions, and Full access to the computer, found in Organization settings > Artifacts on Team and Enterprise plans. You'll see that an artifact was viewed, but not which files its app changed.